# Sending a `fallback` block back to the Messages API

A response from the beta Messages API on Claude Platform (`POST /v1/messages`) can contain a `fallback` block. The block sits inside the assistant turn and separates the content produced before a fallback hop from the content produced after it. Because multi-turn conversations on this endpoint are stateless, the caller resends earlier turns, and this block goes back with them.

In a request, the echoed block has this shape, with placeholders standing in for model names:

```json
{
  "type": "fallback",
  "from": {"model": "<from-model>"},
  "to": {"model": "<to-model>"},
  "trigger": null
}
```

`from` and `to` each identify one hop of the transition by `model`. The optional `trigger` repeats the response block's `trigger` verbatim. The server accepts it and ignores it, so any object or `null` passes.

Position matters far more than `trigger`, since the server relies on the boundary to validate the turn. Three cases follow:

- When thinking runs stand on both sides of the boundary and the block is omitted, the runs merge into one span that the server cannot validate, and the request is rejected.
- When the block is moved into the middle of a single thinking run, the request is also rejected.
- When the block lies between non-thinking blocks, its placement has no effect on thinking validation.

Keeping the block in place does not mean that the whole turn returns intact. Some blocks that came before the turn's final `fallback` block must be left out, and Anthropic's refusals and fallback guide says which to keep. If a `tool_use` block is among those dropped, the request sends no `tool_result` for it.